**Q: Our Claude integration doesn't use thinking at all. I assumed the effort parameter would be pointless for us, since it's a reasoning knob. True?**

It's still useful, because effort isn't limited to reasoning. The parameter applies to every output token in a Claude response: the text and explanations, the tool calls and their function arguments, and thinking when thinking is active. That's why it works with thinking or without it.

On a model that supports effort, such as Claude Opus 5.6, a lower level trades some capability for faster, cheaper responses, and it also means fewer and terser tool calls. In the Messages API you set it on the request, shown here in Python:

```python
output_config={"effort": "low"}
```